# Troubleshooting: the second MCP tunnel client fails on Docker Compose

**Applies to:** Claude Enterprise MCP tunnels on Docker Compose, during a connect token replacement. The connect token is the credential the tunnel client reads at startup, stored in `data/connect-token`.

**Symptom:** You stored the new token and started a second tunnel client, with container IDs held in the shell variables `OLD` and `NEW`. The check for `relay authenticated` printed nothing twice, or printed `at capacity`.

**Current state:** The old tunnel client keeps serving. If it restarts, though, it reads the stored token, and that file now holds the new token.

**Recovery:** Stay in the shell where you ran the switch, in the install's deployment directory.

1. Read why the second client failed, then remove it.

   ```bash
   docker logs "$NEW"
   docker rm -f "$NEW"
   ```

2. When the cause can't be corrected immediately, put the old token back. Take it from your secrets manager and enter it in the command that stored the new one:

   ```bash
   (
     sudo -v && printf 'Connect token: ' && read -rs TOKEN; echo
     [ -n "$TOKEN" ] && printf %s "$TOKEN" |
       sudo install -m 0400 -o 65532 -g 65532 /dev/stdin data/connect-token &&
       sudo ls -l data/connect-token
   )
   ```

   The listing should show the current time and a size above zero.

3. Correct the cause. For `at capacity`, follow the procedure named "The tunnel is at capacity".

4. Repeat the switch from its first step, storing the new token in `data/connect-token`, and then start a second client again.